**Q: We're moving our Claude Managed Agents setup to a self-hosted environment. Since our worker runs the tools there, page fetches and searches will go out from our worker too, right?**

No. The `web_search` and `web_fetch` tools always execute on Anthropic's servers, whether the environment is `cloud` or `self_hosted`. Switching environment type does not change where they run.

What self-hosting hands to your worker is the file and bash tools of the prebuilt `agent_toolset_20260401` toolset. Your worker supplies and runs those, but it does not run the two web tools. To control what the web tools can reach, restrict them with `allowed_domains` or `blocked_domains`, or disable them with `enabled: false`.